Maya coordinates moderators for a trivia-night app whose question writer runs on Claude Platform on AWS. She wants a small console showing what automated safety monitoring has flagged, and she wants to decide who can open it.

The Safety Cases API serves this review, and IAM actions in the `aws-external-anthropic` namespace control access to it. Two of them cover her console:

```text
RevealAccountComplianceReviewCases
  GET /v1/compliance/review/cases
  GET /v1/compliance/review/cases/{id}
RevealAccountComplianceReviewNotices
  GET /v1/compliance/review/notices
```

The first action lists cases and fetches a single case, and the second reads notices. Neither one authorizes reading the flagged prompts and responses, which only `RevealAccountComplianceReviewItem` allows. Both are account-scoped, so her policy uses `Resource: "*"` and spans every workspace and region. She should grant them only to moderators trusted with all of the organization's Safety Cases and flagged messages.